**`query` and `top_k` in a `tool_search` call**

`query` and `top_k` are the two inputs of `tool_search`, the tool-discovery tool in the Claude Cookbook recipe "Tool search with embeddings" (November 24, 2025). `query` is a required natural language description of the tool Claude needs. `top_k` is the optional number of tools to return, and the Python loop uses 5 when Claude leaves it out. Both values go to `handle_tool_search`, which runs the semantic search and returns tool references:

```python
if tool_name == "tool_search":
    query = tool_input["query"]
    top_k = tool_input.get("top_k", 5)
    tool_references = handle_tool_search(query, top_k)
```